The post that drew the most comments was a before-and-after of the Kirby Street install, one of the calendar's proof posts. That finding leads to a question for the owner rather than an automatic extension: "Want me to extend from Jul 30 with more of the proof posts, same two a week?" Jul 30 is when scheduled content runs out, and two a week is the cadence he chose earlier. The scenario, set at a made-up HVAC company, is the second run in the worked example for social-content-engine, a skill in Anthropic's small-business plugin.